A podcast app tags episodes by topic and lets its team switch Claude models through a config file. The developer wants an allowlist so that nobody picks a model unable to return schema-shaped JSON.

Structured outputs on Claude Platform, which make Claude's responses follow a schema, are supported on these models:

- **Fable:** claude-fable-5-2, claude-fable-5-1, claude-fable-5
- **Mythos:** claude-mythos-5-2, claude-mythos-5-1, claude-mythos-5, claude-mythos-preview
- **Opus:** claude-opus-5-6, claude-opus-5-5, claude-opus-5, claude-opus-4-8, claude-opus-4-7, claude-opus-4-6, claude-opus-4-5-20251101
- **Sonnet:** claude-sonnet-5-6, claude-sonnet-5-5, claude-sonnet-5, claude-sonnet-4-6
- **Haiku:** claude-haiku-5-5, claude-haiku-4-5-20251001

The developer copies these twenty identifiers into the allowlist and checks the configured value against it before sending a schema in `output_config.format`. Two entries carry a date suffix that belongs to the identifier: claude-opus-4-5-20251101 and claude-haiku-4-5-20251001.